**Q: Foundry supposedly supports Claude's code execution tool, yet my calls return 400. The Files API fails the same way. Why?**

Look at how your Microsoft Foundry deployment is hosted. Foundry has two hosting options, Hosted on Anthropic and Hosted on Azure. Code execution and the Files API work only on Hosted on Anthropic deployments, and Hosted on Azure answers with a 400. Agent Skills in the Messages API and programmatic tool calling follow the same rule.

All four features are generally available on the first-party Claude API, Claude Platform on AWS and Foundry's Hosted on Anthropic deployments. Switching to Amazon Bedrock or Google Cloud Vertex AI wouldn't help, since neither supports any of them.